**As org admin, do I have to be invited to workspaces my colleagues set up?**

*First week running our Claude Platform account. Several workspaces predate me, and I'm wondering whether someone must grant me rights in each, or whether someone could lock me out of one.*

No invitation is needed. Holding the organization admin role makes you Workspace Admin in all of the organization's workspaces automatically. A lockout from a single workspace isn't possible either: while you are an organization admin, your workspace role is fixed at Workspace Admin and you cannot be removed from a workspace. If your access ever needs to be narrower, the order matters. Your organization role gets changed first, and only then can your workspace access be adjusted.